Getting the body out of a `.with_raw_response` result takes a method call in the Anthropic Python SDK v1, on sync and async clients alike. What 0.x code read through the `content` attribute now comes from `read()`, and what it read through the `text` attribute comes from `text()`. Async code puts `await` in front of each.

```python
# 0.x
response.text
response.content

# v1 (prefix with `await` on the async client)
response.text()
response.read()
```